**Q: An agent of mine should post to Slack as Alice when Alice is using it and as Bob when Bob is. What's the intended way to set that up in Claude Managed Agents?**

Use vaults, a beta feature of Claude Managed Agents (beta header `managed-agents-2026-04-01`). A vault is the collection of credentials that belongs to one end user. The setup takes three steps: create a vault for Alice, add her Slack credential to it, and reference that vault's ID when you create her session. Then repeat for Bob with his own vault.

Each credential is registered one time. After that your application refers to the vault by ID, so it doesn't have to send tokens along with every call, and you don't have to operate a secret store of your own.